**Q: We have a lot of tables. When I write a domain file with the data-context-extractor skill, I take it every table and column has to be in there?**

No. The tips for creating domain files, which come with the data-context-extractor skill's template in Anthropic's Data Analyst plugin, advise a narrower scope. For tables, the advice is to start with the most-queried ones, with the note "Don't try to document everything". For columns, the advice is to include column-level detail only for the important ones and to skip obvious columns, with `created_at` given as the example of one to leave out.